`USER_EXAMPLES.append(extracted_variables)` runs after a generated test case has been parsed in the Claude Cookbook recipe "Generate synthetic test data for your prompt template" (Python). `extracted_variables` is the dictionary that maps each template variable to the value Claude generated for it. `USER_EXAMPLES` is the same list that goes to the recipe's `get_test_data` function as its examples argument, so later calls send the earlier test case to Claude as an example unless the list is reset.

```python
USER_EXAMPLES.append(extracted_variables)
result = get_test_data(prompt_template, USER_EXAMPLES, planning_text)
```